**Keyboard and screen reader additions in Claude Code for VS Code**

People who use VS Code with a keyboard or a screen reader gained two controls in Claude Code 2.1.268. Choosing where an always-allow permission rule gets saved can be done by pressing the Left or Right arrow key. Jumping keyboard focus to the conversation's most recent message is handled by a command named "Claude Code: Focus last message".